**Choosing how a backend watches a workflow run**

A backend that needs to react when a multi-agent workflow run starts, changes phase, or ends should read the session's events in Claude Managed Agents (beta). It can consume them from the primary thread's stream, known as the session's event stream, or list the session's events. That one stream also carries status events from the run's agent threads. A design built on webhooks will miss the run's progress, because `workflow_run.*` events don't trigger them.